An admin who has confined Claude to approved Slack channels might assume that every direct message is now handled. Only the group ones are, since the procedure switches Claude off there and doesn't cover a conversation between one person and Claude. That procedure is turning Claude Tag off by default, done by an organization owner together with the beta Claude Tag API for Claude Enterprise organizations. For one-to-one messages, follow the Claude Tag documentation topic titled "Limit Claude Tag to specific channels."